**How Model Context Protocol working groups are organized**

The Model Context Protocol (MCP) community uses working groups to deliver concrete outcomes, such as SEPs, extensions, and code. Every working group runs under a charter, the document that sets three things for it: its scope, its leads, and its operations.

Fifteen working groups are active:

1. Apps
2. Core Primitives
3. File Uploads
4. Filesystems
5. Governance
6. Infrastructure
7. Inspector V2
8. Interceptors
9. Progressive Disclosure
10. Registry
11. SDK
12. Server Card
13. Skills Over MCP
14. Tasks and Events
15. Transports

Two of these groups look after the running of the MCP project itself, and they are easy to confuse.

The Governance working group deals with processes and values. Its work is refining, documenting, and stewarding MCP governance processes and community values. Sarah Novotny leads it, and its Discord channel is `#governance-wg`.

The Infrastructure working group deals with shared systems. It focuses on shared project infrastructure and on automation that makes routine administration self-service. David Soria Parra, Den Delimarsky, and Sambhav Kothari lead it, and no Discord channel is listed for it yet.

A contributor who thinks an MCP governance process is poorly documented has a topic for Governance. A contributor who wants a routine administrative chore automated, so that people can do it themselves, has a topic for Infrastructure.